An Azure engineer at a transit agency is granting permissions to a code-scanning job. A general setup guide suggests a ready-made role, and she is about to assign it to save time.

The Claude Security plugin's CI.md warns against that choice for its GitHub Action on Microsoft Foundry. The Foundry User role from the cloud providers guide can also read the resource's API keys. She instead creates a custom role with `az role definition create`. It has empty `Actions`, one `DataActions` entry and the resource group as its assignable scope:

```json
{
  "Name": "Claude Security plugin scan",
  "Actions": [],
  "DataActions": ["Microsoft.CognitiveServices/accounts/AIServices/providers/action"],
  "AssignableScopes": ["/subscriptions/SUBSCRIPTION_ID/resourceGroups/RESOURCE_GROUP"]
}
```

She assigns this role to the job's Microsoft Entra application on the Foundry resource alone, which is narrower than the resource group named in the definition.